**Defaults for advisors, session threads and workflow runs**

Within one orchestration block for Claude Managed Agents, spawning session threads and starting workflow runs are on by default, while consulting an advisor model from the session's primary thread is off. The optional settings responsible are `subagents`, `workflows` and `advisor`, in that order. Deleting one from a Terraform configuration does not restore the default; the value already in place is kept. The block holding all three is `multiagent.multiagent_20261001`, part of the `anthropic_beta_agent` resource in the Anthropic Terraform provider.

```terraform
multiagent = {
  multiagent_20261001 = {
    subagents = { disabled = {} }
    workflows = { enabled = {} }
  }
}
```